A retail bank's chief information officer has three separate worries: no clear plan for AI, aging systems, and back-office processes that run by hand. She asks whether the Bain and Anthropic tie-up covers only one of these or all of them.

When Bain & Company and Anthropic announced their global partnership on August 25, 2026, they named three areas in which they would work together on client engagements: AI strategy, technology modernization, and AI-enabled operations. Her planning question falls under the first, her aging systems under the second, and her manual processes under the third. In this work, clients get Anthropic's Claude models combined with Bain's cross-industry experience in business transformation and AI deployment.